One Claude Code session at Leila's startup cost far more than usual. The developer says several helpers were working in parallel, and Leila, who watches spending at the LLM gateway, wants to know which helper was responsible.

Those helpers are subagents, agents that Claude Code spawns inside a session. Two request headers identify them:

- `x-claude-code-agent-id` names the subagent that issued the request. It is present only on requests from an agent spawned inside the session.
- `x-claude-code-parent-agent-id` names the agent that spawned the requesting agent. It is present only for nested agents.

Leila combines the agent ID with `x-claude-code-session-id`, the session's unique identifier, to attribute cost to each parallel agent. Where one agent spawned another, the parent header lets her roll the child's cost up to it. Her report must allow either header to be missing.